**Features that depend on SCIM**

Provisioning rules, group mappings, and group-specific settings in Claude for Government all require SCIM, the protocol through which an identity provider pushes users and groups. They act on directory groups, and those groups arrive from the provider over SCIM. Seat tiers are different. A person's seat tier determines their model access and usage limits, and an organization owner can assign it on the Users page with no SCIM connection.